`ant` CLI 2.0.0, Python `anthropic` 2.0.0, TypeScript `@anthropic-ai/sdk` 1.0.0, and C# `Anthropic` 13.0.0 have two things in common. Each is the first release of its package to use Claude API version `2026-10-21`, and each is the first to be licensed under the Apache License, Version 2.0. The other Claude API SDKs follow the same rule and take the Apache license with their first release for `2026-10-21`. Any release older than these keeps the MIT License.